Wei is building an intranet catalog of the plugins his architecture firm offers in claude.ai. He has been copying titles, blurbs and version numbers by hand from each plugin's manifest, `.claude-plugin/plugin.json`, and they keep going stale.

The Plugin object in the Plugins API (Claude Enterprise organizations only) carries all three. `display_name` and `description` are the display name and description of the served version, meaning the version claude.ai serves to members. `manifest_version` is that version's manifest `version`, normalized for display.

```json
"description": "Reviews pull requests against your team's conventions.",
"display_name": "Code Review Helper",
"manifest_version": "1.2.0"
```

These values follow the served version, so a newer upload that isn't being served yet is not what they describe. Any of the three can be null, so Wei's catalog template needs a fallback for each.